**Listed enrollments: the account used at enrollment**

`GET /v1/organizations/academy/enrollments` in the Admin API returns enrollments only for current members, and only those that count toward your organization. When a member enrolled in a course on Claude Academy before bringing it over from Skilljar, the former course site, the deciding factor is the organization or personal account that they were signed in to at enrollment. An enrollment that the member later moves from a personal account to your organization counts toward your organization.